Former users of Claude Cowork's retired Dispatch feature may still want to message Claude by phone and have it handle files on their computer. One way is to connect a folder on the computer and ask Claude to run a thread in it, which works as long as the machine stays awake and connected. This capability belongs to the new version of projects. It is in beta with a gradual rollout, so an account may not have it yet, and it isn't a feature-for-feature replacement for Dispatch.